Step 4 error handling in the clinical-trial-protocol skill (Anthropic's healthcare plugin, anthropics/healthcare) covers two missing prerequisites. If Step 3 is not completed, Claude is told to show an error that displays the current `step_3_status`:

```
Error: Step 3 must be completed first.
Current status: step_3_status = [status]
```

A second error appears when the required protocol section files are absent:

```
Error: Required protocol section files not found.
Expected:
  - waypoints/02_protocol_foundation.md (Phase 2 output)
  - waypoints/03_protocol_intervention.md (Phase 3 output)
```